A Claude Cowork project can be created from a working folder, the local folder that Cowork reads from and writes to. Once the project exists, instructions, memory and scheduled runs stay attached to that folder. This setup suits a task that comes back every close, such as the variance commentary a finance team prepares for each monthly review.